`/api/meetings` is the endpoint in the Zoom plugin's Node.js chaining example that creates a meeting. It POSTs JSON with a Bearer token to `https://api.zoom.us/v2/users/{hostUserId}/meetings`, sending `topic`, `type: 2`, `start_time`, `duration` (default 30) and `timezone` (default `UTC`). The host ID is read from `ZOOM_HOST_USER_ID`, which server-to-server (S2S) meeting creation requires. With that variable unset, the endpoint answers 500 with the error `missing_host_user_id`.

```js
const body = {
  topic: req.body.topic || 'Auto Meeting',
  type: 2,
  start_time: req.body.start_time,
  duration: req.body.duration || 30,
  timezone: req.body.timezone || 'UTC',
};
```